**Q: Minimum fields a client must send to get a Zoom Video SDK token, per the Zoom plugin's spec?**

Two fields are mandatory in the Video SDK Token Contract Test Spec, a reference file of the partner-built Zoom plugin in Anthropic's knowledge-work-plugins repository:

- `sessionName` is the session or topic identifier used for the join.
- `userName` is the display name shown in the session.

Both are marked as required inputs to the backend token contract, which the spec defines once for Android, iOS, macOS and Unity clients. The contract's other two inputs, `roleType` and `expirationSeconds`, are optional, so a request carrying only `sessionName` and `userName` covers everything that is required.